A skeptical senior developer asks how anyone could know the drafted troubleshooting guides work on incidents they weren't written from. Phase 3 of Anthropic's On-Call Kit setup (anthropics/oncall-kit), Validate, tests exactly that. During the earlier Mine phase, 5–10 past incidents are reserved as holdouts and never used for drafting, which makes the test blind. Validate replays those holdouts against the drafted playbooks and grades each answer ✅, ⚠️, ❌ or 🚫 in a fresh context. The result is a grading table. To pass the gate, at least 70% of the grades must be ✅ or ⚠️ combined, and there must be zero 🚫, the mark for a harmful answer. Otherwise setup goes back to Mine. The kit also suggests showing the table to teammates who doubt adoption is worthwhile, as this developer does.